Two executives at one company have different questions. The chief information officer (CIO) must pick purchasing software that suits her existing systems, and the chief financial officer (CFO) wants to check next year's technology spending against outside expectations. Anthropic's October 28, 2026 article on IDC offers both as illustrative uses of IDC Quanta, IDC's technology intelligence platform, in Claude. The CIO asks which procurement software vendors best fit her architecture and business requirements. Claude returns the top three, based on IDC's procurement database and MarketScape research, as an Excel scorecard her evaluation team can act on. The CFO uploads the IT budget and asks how it compares to IDC's forecast. Claude shows where the two differ and by how much, while the data stays private to the customer.